# Briefing: the commerce-evals skill in commerce-builder

The commerce-builder Claude Code plugin, kept in the GitHub repository anthropics/commerce-agents, includes a skill named commerce-evals. Its subject is authoring and running behavioral evals for a shopping agent or a merchant agent. It covers five topics: the case shape, authoring rules, code graders and judges, the run pattern, and poisoned fixtures. The skill is meant to load when someone is writing eval cases or rubrics, or deciding how a suite runs.

**No harness is supplied.** The repository ships no eval harness, and the suite belongs to the builder. The skill's reason is that a case only means something against the builder's own catalog, orders, and fixtures.

**Some behavior stays out of the suite.** Gate behavior that needs no model (provenance, caps, guardrails, approval) is unit-tested with `FakeClient` in `commerce_common/testing.py`, where `commerce_common/` stands for `commerce-common/commerce_common/` in the reference repo. Evals are for what the model decides.

**The case format lives in one place.** The skill is the one home of the case shape and the scorer names, and the `/author-commerce-evals` command refers to it. A case is a JSON object with these fields:

- `id`, in the form `<flow>-<nnn>-<behavior>`
- `priority`: critical, high, medium, or low
- `difficulty`: easy, medium, or hard
- `tags`, `skip`, `state`, `turns`, and `expected`
- `notes`, which records what the case pins and the fixture fact that decides it

**Reporting and unfinished cases.** The two rating fields, `priority` and `difficulty`, let a report say which failures matter. A case that cannot run yet is not deleted; it carries `skip` with the reason it cannot run.